Sending each customer an enrollment link and then checking for Anthropic's approval replaces your own eligibility check in one situation. On Amazon Bedrock, you do this if Anthropic told you that your end customers (your company's customers) apply to Anthropic directly for zero data retention (ZDR), because none of them is eligible until Anthropic approves them. Any company that received that instruction from Anthropic uses a separate process, named "Let end customers apply for zero data retention".